For a nonprofit's grant-writing tool, one developer built a loop by hand: ask for a draft, run a second prompt to score it, paste the complaints back, repeat. Each job produces exactly one document.

Claude Managed Agents has this loop built in as an outcome. When a session's job is a single checkable deliverable, such as an artifact, a report or a PR, the default kickoff is a `user.define_outcome` event rather than `user.message`. The event carries a description and a rubric, meaning the criteria for the work. The harness that runs the agent grades every iteration against the rubric, and the agent revises until it passes.

In Python the event is sent through `client.beta.sessions.events.send`, just as a message would be. A kickoff uses one event type or the other, never both, so the grant tool drops its opening `user.message` once it defines an outcome.